In connector sign-up with Claude, a beta feature of Claude Platform, the `redirect_uri` and `state` in Claude's authorization request are the values your authorization server uses to report an outcome to Claude. Claude's request is the one that asks for access to the person's account with you, and your server saves it when it arrives. Redirects carrying `error=access_denied` or `error=server_error` go to that saved `redirect_uri` and include Claude's `state`, which is separate from the random `state` you send to `auth.claude.com`.